**First week with Claude Code: how do I check prompts inherited from an older project?**

*I took over a repo that calls the Claude API. I can't tell which parts were tuned for some previous model.*

Use the `prompt-audit` command. It belongs to the Claude API skill, which ships with Claude Code. Start Claude Code and enter the command:

```text
$ claude
> /claude-api prompt-audit
```

The command reads the project's prompts and also its request code, then reports what was written for a different model. Both halves matter for an inherited repo: in Anthropic's support-desk example, the findings covered contradictory prompt rules and a `budget_tokens` parameter that returns a 400 error on Claude Opus 5.